A software-testing agent built on Claude Sonnet 4 clicks through a desktop application, edits files, runs scripts, and connects to an outside issue tracker. Its owner wants to know which of these integrations need work before the switch to Claude Sonnet 5.6.

Two tool steps apply to every starting model. If the agent uses an earlier version of the computer use tool, move it to the computer use toolset. If the Claude API rejects an MCP server, such as the one for the issue tracker, rename that server.

Starting from Claude Sonnet 4 adds two more. Update the text editor and code execution tools, which cover this agent's file edits and scripts. Also handle the context window stop reason in the code that checks why a response ended. The Claude Sonnet 4 steps cover earlier Sonnet models as well, such as Claude Sonnet 3.7.